Does batching require a special or larger Claude model? It does not. IDs such as `claude-fable-5-2`, `claude-mythos-5-2`, `claude-opus-4-8` and `claude-haiku-4-5-20251001` all appear among the supported models, and the general rule is that every model is covered. A developer can select the model that suits the task and still submit the Messages requests together for asynchronous processing at a 50 percent discount. The feature with this full coverage is the Message Batches API.